How a company is run and where it could expand are handled separately in the sell-side memorandum outline from anthropics/financial-services. Supply chain and vendor relationships, technology and systems, facilities and geographic footprint, key personnel and organizational structure describe the running of the business. White space analysis, technology investments, operational improvements, M&A or add-on opportunities, and organic levers (new products, markets, pricing) describe expansion. The cim-builder skill in the Investment Banking plugin titles these chapters of a Confidential Information Memorandum Operations and Growth Opportunities.